Kwame begins his prompts with "don't change anything yet, just tell me your approach," and hopes Claude holds off. He is fixing a login failure in his school's club-signup app and wants to agree on the approach first.

The Claude Code VS Code extension has a permission mode for this. In **Plan** mode, Claude describes what it intends to do and waits for approval before making changes. Kwame can click the current mode's name at the bottom of the prompt box, select **Plan**, and then send his task. To switch modes and send the task in one step, he types `/plan` followed by the task in the prompt box:

```text
/plan fix the auth bug
```

For other work, he replaces the text after `/plan` with whatever he wants planned.